**Design note: a Claude summarization service for long agreements**

**Purpose.** Our team reads lengthy agreements before deciding how to respond to them, and this service will produce summaries with Claude. The rationale comes from Anthropic's Claude Cookbook guide "Summarization with Claude" (August 2024). It argues that a methodical approach pays off through Claude's speed and efficiency, leaving people more time for the actual decisions. The service therefore produces summaries, and staff make the decisions.

**Long inputs.** Among the guide's best practices is implementing effective, advanced strategies for long documents. We will treat length as a design concern from the start. Our plan is to try several chunking strategies, meaning different ways of splitting a document into parts, since the guide lists that experiment as an improvement step.

**Ongoing evaluation.** The guide advises evaluating and refining the approach on a regular basis, so evaluation will be recurring work. Each round follows the improvement steps it describes:

- analyze the evaluation results for strengths and weaknesses;
- refine prompts for specific issues, such as conciseness or completeness;
- tune the `max_tokens` parameter, noting that sampling parameters such as temperature are not supported on current Claude models;
- add post-processing steps that enhance summary quality.

**Ethics and limitations.** Anyone building such a system is advised by the guide to consider the ethical implications of AI-generated summaries and their limitations. We have made this a standing item, to be discussed before launch and revisited in each evaluation round.